**Pending sign-ins that belong to nobody**

Rafael, a backend engineer, runs a Model Context Protocol (MCP) server that sends users to a payment page. He keeps pending requests in a table with no owner column, checks who the user is only at the start, and allows unlimited new requests.

His flow is URL mode elicitation, where the server directs the user to a URL in the browser and tracks the interaction by `elicitationId`. MCP proposal SEP-1036 (created 2025-07-22, status Final) requires servers to bind elicitation state to authenticated user sessions, verify user identity at the beginning and at the end of the flow, and implement appropriate rate limiting. Rafael ties each pending record to the authenticated session, adds a second identity check on completion, and limits request rates.

Changes after finalization are absent from SEP-1036, so he should read the current MCP specification too.